`check.py` is the setup checker in the building-blocks code-along of Anthropic's cwc-workshops repository, which holds Code with Claude workshop materials. It should print three lines starting with `ok`, and when something is wrong it says what to do. One problem it can report is an Anthropic SDK that is too old. The README's fix for that message is to upgrade the `anthropic` package:

```bash
pip install -U anthropic
```